**Does Claude think while it writes a compaction summary?**

The answer follows from the request itself. Whatever `thinking` value a Claude API request carries also applies when the summary is produced, and `max_tokens`, the limit shared by thinking and text, bounds that work. Two features trigger such a summary call and share this behavior: compaction at a token threshold, requested with a `compact_20260112` edit, and compaction on demand, requested with the `compaction` field.